A personal Claude account closes when its migration to a Team or Enterprise organization finishes, or a few weeks later if the subscription was bought through the Apple App Store. A closed account can't be opened, and nothing can be exported from it. Anything still in it is deleted with the account under Anthropic's data retention practices. That includes Claude Docs, other artifacts that didn't move, custom skills, and Cowork tasks in the cloud, so anything worth keeping has to be saved beforehand.